Did the harness summarize under the conversation's own `system` and `tools`? Did the request that adopted the summary keep the values the summarizing request used? Were the messages removed from the front exactly those sent for summarizing? For Claude API on-demand compaction (beta `compact-2026-09-04`), the preserved-thinking migration script `prefix_diff.py` answers all three questions. It does so when the request carrying the `compaction` field is itself among the captured requests, so record that call along with the ordinary turns.